**Q: In the sample privacy wording from the clinical-trial-protocol skill's FDA template, participants' contact details travel to the Data Coordinating Center along with their results, don't they?**

A: They don't. In the example text of Section 10.1.3 of FDA-Clinical-Protocol-Template.md (anthropics/healthcare), contact information is stored securely at each clinical site for internal use during the study. Research data sent to the Data Coordinating Center excludes contact and identifying information; participants and their data are identified by a unique study identification number. The data entry and study management systems are secured and password protected. At the end of the study, all study databases are de-identified and archived at the center. Records stay in a secure location for as long as the reviewing Institutional Review Board (IRB), institutional policies or sponsor requirements dictate.